**Q: This is my first time submitting an MCP server to the Claude connector directory. I'm picturing a person at Anthropic reading through it for weeks. What actually happens after I hit submit?**

The first pass is automated. Anthropic scans your submitted server automatically for policy compliance and, by default, approves it as a Community connector. Community is one of two labels a directory connector can carry, the other being Verified. After the approval there is one more step that belongs to you: you publish the connector. The slower review, in which reviewers run a functional test of each tool, is Verified review, and Anthropic may escalate a listing to it later if the listing is flagged as highly useful to Claude users.